Reports by project and project tag in the Usage and Cost Analytics API place some cost under no project, shown as a `null` project. One example is part of the cost of each claude.ai Research run. Another is most usage from before reporting by project was available to the organization. Plan for this cost before charging departments from the reports, which are in beta for Claude Enterprise organizations with access to project tags.